**Q: What does the `mcp-client-2026-11-21` header do? I found it in a colleague's branch.**

It is a beta header for the Claude API's MCP connector, and it enables images from MCP tools. Anthropic launched that feature in beta on December 18, 2026.

With the header on a request, two things happen when an MCP tool returns an image. Claude receives the image, and the response includes it in the `mcp_tool_result` block, which carries the tool's result. Your colleague is probably connecting a tool that returns pictures, such as a rendered diagram or a product photo. Review any code that reads `mcp_tool_result` blocks so that it is ready to find images there, and keep in mind that the feature is in beta.